Before sending `context_management` in a `/v1/messages` request to have old tool results or thinking blocks cleared, a Claude API developer has to include a beta header. The exact value is `context-management-2025-06-27`. Although the header text reads "context-management", the feature it enables is named context editing. That feature is in beta on all models, and the similarly dated strategy names `clear_tool_uses_20250919` and `clear_thinking_20251015` are separate identifiers from the header.